A finance lead keeps seeing the same line postponed in each year's plan: leaving the company's old commercial database. He asks why the estimate is always so large.

Anthropic's case study of the cloud consultancy Caylent lays out the arithmetic. When a customer moves from a legacy commercial database to a modern open-source one on AWS, thousands of stored procedures, the routines kept inside the database, have to be translated one by one. Each takes roughly four hours, and the work needs engineers fluent in both platforms, an expertise that is rare. One migration can therefore cost more than 10,000 hours of engineering work before a single workload is validated.

Many of Caylent's customers responded by deferring migration entirely and letting technical debt compound. Caylent built its Claude-based delivery system, Caylent Accelerate, to break that math.